**Typing into a mod's text field from a test**

A Claude Code mod test may need to fill an `Input` and submit it, or fill it and stop before Enter. One method on the `$.ui.mount` handle covers both cases: `input`. Submitting is what happens by default, and `kind: 'change'` leaves the Enter press out. Multi-line text is possible too, since `\n` is allowed in the text when the field has `rows`. The TypeScript below uses `ui` for the handle and assumes that `new-note` has `rows`.

```typescript
await ui.input({ key: 'new-note', text: 'buy milk\nbuy eggs', kind: 'change' })
```